Listing every failure that a Claude account login can produce is the last ticket before a glaze-recipe calculator for potters ships. The developer wonders whether login has an error vocabulary all its own.

Mostly it doesn't. Signing in with Claude, a Beta Service that can change, shares endpoints, client authentication and token requests with Linked billing, and the same OAuth protocol errors apply. The exception is errors about billing, which a login-only app can leave off its list.

Certain cases have handling specific to sign-in, and that handling wins where the two differ. For `access_denied` on the redirect, explain that the sign-in didn't complete, don't assume that the person declined, and offer another way to log in. For `invalid_grant` on a refresh, sign the person in again. `invalid_scope`, `invalid_client` and `unauthorized_client` have sign-in cases too, several tied to settings on the app's **Permissions** tab.